**A stalled eval score as the signal**

A score that still shifts after each prompt edit means prompt work remains, so another round of editing and rerunning is due. A score that no longer responds, while sitting under the minimum you need (the accuracy floor), means something else: the model is missing a capability. Claude Academy's Introduction to Evals course treats that plateau as the condition for upgrading to a bigger model, a move that raises the price of each request from then on.